**Get Google-Managed Project Data Controls**

Get Google-Managed Project Data Controls is a beta Claude API endpoint that returns a Google Cloud project's encryption keys and storage buckets for Claude on Google Cloud's Agent Platform, with each region's status. The `anthropic-beta` header value shown below is required. The path takes the project number, such as `123456789012`, not the project ID, and your organization must have proved that it owns the project.

```bash
curl https://api.anthropic.com/v1/organizations/providers/google/projects/$PROJECT_NUMBER/data_controls \
    -H 'anthropic-version: 2026-10-21' \
    -H 'anthropic-beta: google-managed-data-controls-2026-09-01' \
    -H "Authorization: Bearer $ANTHROPIC_API_KEY"
```